An HTTP 403 error from `POST /v1/agents` on Claude Models on Google Cloud (Anthropic managed) means that the caller lacks the IAM permission `agents.create`. Changing an agent through `POST /v1/agents/{agent_id}` depends on `agents.update` in the same way, and `POST /v1/agents/{agent_id}/archive` depends on `agents.archive`. A caller with only `roles/claude.viewer` is refused on all three routes, since these permissions come with the predefined roles `roles/claude.user` and `roles/claude.admin`. Deletion is not offered for agents, although they can be archived.